Dolores Whitfield runs IT for a county records office that uses Claude for Government. Her staff keep asking why the product behaves one way for some purposes and how that could be changed, and she has been answering each email separately. What she wants is one place to decide how Claude behaves for the whole office.

That place is the organization-level Config page. Claude for Government provides it for organization owners, the people who set product behavior for everyone in their organization. Settings chosen on the Config page apply at the level of the organization rather than to one person at a time. Dolores is an organization owner, so she opens the organization view of the admin portal, goes to **Settings > Config**, and sets the product settings for all of her members there.